Freelance web developer Ben watches his expenses closely. He would like automated checks on every client change, but he needs to know which ones add a separate charge before making them a habit.

Claude Code bills its two reviews differently. The local `/code-review` counts toward normal usage. `/code-review ultra` starts ultrareview, a cloud multi-agent review, and costs roughly $5 to $25 per review after any free runs, depending on the size of the change.

Pro, Max, and Ultra plans include 3 free ultrareview runs, a one-time allotment per account that doesn't refresh. Team and Enterprise plans include none and bill the organization. Paid reviews need usage credits turned on, which Ben can check with `/usage-credits`. Ultrareview is a research preview, so its pricing may change. Ben uses `/code-review` routinely and saves `/code-review ultra` for large changes.